**Refused grants and organization policy refusals**

Grants and organization policies cause two separate failures in the Terraform apply for customer-owned storage on Google Cloud Storage, a feature of Enterprise Frontier Safeguards (beta). If Google Cloud refuses a grant to an Anthropic account or to Cloud Storage, allow those accounts and apply the file again. If an organization policy refuses the encryption key or the bucket, check your other policies first and then apply again.